**I administer Claude Tag for our Slack. Can I decide guest handling while adding a channel, and how often does Claude repost its progress checklist?**

The Claude Code 2.1.274 release notes cover both. Claude Tag admin settings gained a Guests setting on the Add channel and Add workspace forms, so owners can choose up front among Inherit, Allow, Channel only or Restrict. Claude's live progress checklist in Slack was also improved. It is now capped at 2,000 characters, and in busy threads it is reposted at most every 15 minutes. Older "Latest task list" links get updated as well.